A developer is sketching a database table to cache past changes to her agent's notes, and she needs to know which columns to plan for before she makes her first call.

The example 200 response of the Claude API's beta Retrieve a Memory Version endpoint shows thirteen fields of a memory version, which is one recorded change to a memory. Identifiers are `id`, `memory_id` and `memory_store_id`. The change is described by `created_at`, `operation` (`"created"` in the example), `created_by` and `type`, which reads `"memory_version"`. The stored material appears in `content`, `content_sha256`, `content_size_bytes` and `path`. Redaction is covered by `redacted_at` and `redacted_by`.

Her columns for `content`, `path`, `content_size_bytes` and `content_sha256` must allow nulls, because a redacted version returns `null` for those four.